**Listing compliance activities from the shell**

To pull a page of compliance activities from a terminal, set `ANTHROPIC_COMPLIANCE_API_KEY` to a compliance API key and run the command below.

```bash
curl https://api.anthropic.com/v1/compliance/activities \
    -H 'anthropic-version: 2026-10-21' \
    -H "Authorization: Bearer $ANTHROPIC_COMPLIANCE_API_KEY"
```

The version header here carries `2026-10-21`, and the host is `api.anthropic.com`. This is the example request for the activity listing endpoint of Anthropic's Compliance API, `GET /v1/compliance/activities`, which returns a paginated list.